Scheduled tasks in Claude Desktop on third-party (3P) 19.56994.0 or later can include design work: Claude can create and change designs and slide decks during their runs. In those versions, **Manual** mode lets Claude create and save designs and decks without asking in a chat or in a scheduled run in the Claude tab. Claude still asks before some changes, such as uploading an image or a font, and before it adds a file directly from one of the user's folders.